**Q: We'd like tool details in our Claude Cowork telemetry. That's basically just tool names and timings, so nothing sensitive, correct?**

Tool names and execution times are recorded even without tool details, and turning tool details on exports considerably more. When content capture, set with the `otlpContentCapture` device policy, includes tool details, Claude Cowork's OpenTelemetry events carry file paths, command arguments, and other tool inputs in the `tool_input` and `tool_parameters` fields.

Those fields may include sensitive values. Plan your retention and access policies accordingly, deciding how long the events are kept and who can read them, and route them through a collector that meets your organization's policies for logging that content. This monitoring is available on Team and Enterprise plans.